**Multi-cloud shop: one beta name everywhere for background summaries?**

*We reach Claude through several providers. Where can we run compaction in the background, and is enabling it the same on each?*

The beta to enable is `compact-2026-09-04`. Background compaction, where the summary request runs while the conversation carries on, has beta status on six platforms:

- Claude API
- Amazon Bedrock
- Amazon Bedrock `bedrock-runtime`
- Claude Platform on AWS
- Claude Models on Google Cloud (Google managed)
- Microsoft Foundry

One of them has a special route. With `bedrock-runtime`, you use the InvokeModel API and put the beta in the request body. On the Claude API, the Python SDK takes it as `betas=["compact-2026-09-04"]` on `client.beta.messages.create`.